The product manager of a pharmacy stock-forecasting tool wants to tell the board that every agent conversation gets an automated safety review. Her developer, who runs self-hosted Claude Managed Agents, needs to correct the word "every".

The reviews come from risk detection, which checks agent sessions and flags risky ones, and it has defined boundaries:

- **Agent selection:** a check covers only the agents that an administrator selected.
- **Session age:** a check covers sessions from the last 28 days, so older ones are out of range.
- **Session size:** checks skip very large sessions.
- **Spend:** the limit is $2,000 USD a day at list prices.

An accurate sentence for the board says that recent sessions of selected agents are reviewed, very large ones excepted. If a forecasting agent is missing from the selection, someone with the `admin` role has to add it.